After a merger, one platform engineer owns two parking-permit products: a city portal secured with Spring Security and a campus portal whose logins run through WorkOS. Each expects RS256 and rejects tokens from Claude account logins.

Sign in with Claude is in beta and signs ID tokens with ES256 until an app is switched to RS256, so each product has to expect ES256.

For Spring Security, she configures a resolver that returns ES256 as the expected algorithm. Spring's Advanced Configuration page for OAuth 2.0 login covers it: https://docs.spring.io/spring-security/reference/servlet/oauth2/login/advanced.html.

For WorkOS, she opens the OIDC connection's **Advanced settings** and sets the WorkOS **ID token signing algorithm** to ES256. The Claude Console has a setting with the same label, but the two do different jobs. The WorkOS one decides what WorkOS accepts, and the Claude Console one decides how Anthropic signs.